# Appending is cheap: actions that preserve the Claude Code prompt cache

Every message sent in Claude Code produces a new API request that carries the whole context. Prompt caching lets the API reuse the opening portion of that request, the prefix, when it exactly matches recently processed content. An action is therefore harmless to the cache if it adds content only at the end of the conversation or leaves the request untouched.

Eight everyday actions meet that test: editing files in your repository, editing CLAUDE.md mid-session, switching between the Manual and accept edits permission modes, changing output style, invoking skills and commands, running `/recap`, rewinding the conversation, and spawning a subagent.

Editing a source file that Claude has already read is the clearest case of an untouched request. The conversation holds a copy of what Claude read, and changing the file on disk does not alter that copy.

Three other actions work by appending. When you change output style through `/output-style`, `/config`, or the `outputStyle` setting, Claude Code delivers the new style's instructions as a message in the conversation. The style applies from your next message, and that request still reads the system prompt and earlier turns from the cache. Skills and commands behave similarly: their instructions arrive as user messages at the point where you invoke them, so earlier content stays as it was. The `/recap` command produces a summary for display in your terminal and adds it as command output, whereas `/compact` replaces the message history with its summary.

One exception concerns skills and commands. If a skill or command has a `model` value that applies, invoking it can be a model switch for that turn, and a model switch triggers an uncached turn.